**Q: Our scripts run Claude Code in print mode, and stderr has started showing `[claude-code:unrecognized_model]`. What triggers that, and how do I quiet it?**

That line is a diagnostic introduced in Claude Code 2.1.233 (August 14, 2026). From that release, print mode wrote `[claude-code:unrecognized_model]` to stderr when a request went out for a model ID that Claude Code didn't recognize. Seeing it means the ID your scripts request is one Claude Code doesn't know.

To silence it, map that model ID with `modelOverrides`. Before you do, look at the ID itself: a typo would also be unrecognized, and in that case the ID should be corrected instead of mapped.